**Tuning for latency on self-hosted Claude Managed Agents. Can I make the servers poll the database every 10 ms for waiting work?**

No, `50ms` is the shortest interval allowed. The setting is `scheduler.claim_poll_interval` (environment variable `CMA_SCHEDULER__CLAIM_POLL_INTERVAL`), and its default is `1s`.

It controls how often a server looks in the database for waiting work when that server has a free turn slot, meaning room to run another turn. The number of turns that one server runs at once comes from a different setting, `scheduler.max_concurrent_turns`.

The poll interval applies only with `store.backend: postgres`. It isn't used with the `memory` store.